**Leaving the loop too soon with work outstanding**

Client code written to break at a session idle can quit a Claude Managed Agents (beta) session while a dynamic workflow run is unfinished. The session status is held at `running` only by runs that are actually running. One that the client's interrupt halted has no such effect, yet it has not reached `workflow_run.status_ended`. Testing the set of open runs before breaking guards against this case, which is that of a paused run.